**It makes me a bit nervous that Tasklet agents act while nobody is watching. What did the company say about how Claude handles that?**

The Tasklet team reported finding Claude particularly reliable in unattended operation, according to Anthropic's case study. What they described was Claude taking careful, considered actions when uncertain. That finding comes from a product that used Claude Sonnet 4.6 for standard workflows and Claude Opus 4.6 for complex reasoning. CEO Andrew Lee explained why the team cared about it: "Safety and reliability matter a lot when agents are running autonomously without human oversight." Tasklet's agents run in the cloud around the clock.